Students on Hana's language-learning platform watch feedback on their essays appear while Claude writes it into a tool call. Because the feedback is one long field, the screen stays empty for a while and then fills all at once. Hana wants it to flow the way chat text does.

Fine-grained tool calling in the Claude API fits this goal. It does one main thing: it disables JSON validation on the API side. By default the API buffers tool-argument chunks until a top-level key-value pair is complete and valid. With fine-grained tool calling, chunks arrive as soon as Claude generates them, with no buffering delays between top-level keys, which is closer to traditional streaming.

Hana enables it by setting `eager_input_streaming` to `True` on her feedback tool's definition. The trade-off is critical: with validation off, her application's code must handle invalid JSON itself.